**My app spins up lots of sessions with Claude Managed Agents and then polls them. How many calls per minute do I get for each kind?**

Claude Managed Agents has one figure for creating and another for reading. Create endpoints, such as those for agents, sessions, and environments, allow 300 requests per minute. Read endpoints, such as retrieve, list, and stream, allow 1,200 requests per minute. Starting a session falls under the 300, while retrieving one to check on it falls under the 1,200.

Both limits apply per organization, so budget them across everything your organization runs, not only this app. They are also separate from the Messages API rate limits.